A product engineer asked Claude Code to plan a refactor of her checkout flow, and the proposed plan was close but touched a module she wanted left alone. She needed a way to turn the plan down and explain why in the same step. Claude Code 2.0.57, released December 3, 2025, added a feedback input when rejecting plans, allowing users to tell Claude what to change. On that version, rejecting the plan gave her a place to type her correction, for example "keep the payments module as it is and move the validation step earlier." Her rejection then carried the specific changes she wanted from Claude instead of a bare refusal.